Does a giant tool catalog confuse the model or just inflate the bill? The developer of a university's course-advising agent, now carrying several hundred tool definitions, needs to know before arguing for a refactor.

Anthropic tested this on an earlier Claude model. An issue-triage agent had its own two tools plus real definitions from public MCP servers, up to 502 tools in total. With every definition loaded, the run cost climbed from $0.55 to $1.02 at 502 tools, tracking the schema tokens on each request. With the extras marked `defer_loading` behind tool search, which loads definitions only when needed, the cost stayed flat at $0.56.

Accuracy was in the same range either way, and the model never called a wrong tool. At that scale, unused definitions cost money, not correctness, so the case for deferring them on the Claude API rests on cost.